**Q: My Zoom Meeting SDK integration on macOS is acting up, and honestly I don't have the afternoon to read docs. Does the Zoom plugin for Claude have some quick checklist I can run through?**

It does. The `zoom-meeting-sdk-macos` skill, found in the partner-built Zoom plugin in the GitHub repository anthropics/knowledge-work-plugins, includes a file named `RUNBOOK.md`. The skill lists it under the heading "Operations" and describes it as a "5-minute preflight and debugging checklist." It is meant for Zoom Meeting SDK integrations in macOS apps, both as a preflight check and when debugging. The same skill also links a separate file on common issues, `troubleshooting/common-issues.md`.